**First time combining caching with batches in the Claude Python SDK. Which types do I import, and where does the cache marker go if all my requests share one long product manual?**

Import `Request` from `anthropic.types.messages.batch_create_params` and `MessageCreateParamsNonStreaming` from `anthropic.types.message_create_params`. Give every request in the Message Batch an identical `system` list, put `"cache_control": {"type": "ephemeral"}` on the large shared text block, and vary only the user message:

```python
import anthropic
from anthropic.types.message_create_params import MessageCreateParamsNonStreaming
from anthropic.types.messages.batch_create_params import Request

client = anthropic.Anthropic()

system = [
    {"type": "text", "text": "You answer questions about a product manual.\n"},
    {
        "type": "text",
        "text": "<the entire product manual>",
        "cache_control": {"type": "ephemeral"},
    },
]

questions = {
    "setup": "Summarize the setup steps.",
    "warranty": "What does the warranty cover?",
}

message_batch = client.messages.batches.create(
    requests=[
        Request(
            custom_id=custom_id,
            params=MessageCreateParamsNonStreaming(
                model="claude-opus-5-6",
                max_tokens=1024,
                system=system,
                messages=[{"role": "user", "content": question}],
            ),
        )
        for custom_id, question in questions.items()
    ]
)
```

Cache hits in batches are best-effort, so this layout makes them more likely but not certain.